Adjusting only the effort for a fallback model can cost a Claude API request its structured outputs format. This happens under `server-side-fallback-2026-06-01`, where the object on a `fallbacks` entry overwrites the request's object entirely, so leaving out `format` removes the format. Under `server-side-fallback-2026-07-01` the two objects merge one field at a time, and the format is removed by setting `format` or the whole object to `null`. Apart from those cases, server-side fallback (beta) passes the format along. The object in question is `output_config`.